`bash_20250124`, the Claude API's bash tool, delivers commands that are untrusted model output, and the application executing them needs layered protection:

- Run in an isolated environment: a container, a VM or a restricted user.
- Permit only the executables on an allowlist.
- Reject the shell operators `&&`, `|`, `;`, `` ` `` and `$()`.
- Set timeouts and resource limits.
- Log every command.

A blocklist of forbidden programs is not sufficient protection. Anthropic hosts no sandbox for this client-side tool, so the isolated environment is the developer's to host.